A lab manager wants a long forecasting job to proceed without pausing for questions and without stopping other programs on her workstation.

The README of Clinical Trial Forecast, a skill in Anthropic's anthropics/life-sciences repository, has users create a Claude Science project and paste these custom instructions:

```
This project runs the clinical-trial-forecast skill.
If your first message begins "HOW THIS STEP IS RUN HERE", you are a helper (a sub-agent): do what that message says and skip the rest of this note.
- Every helper the skill's workflow script hands you is done by a sub-agent, never by you. Treat the loop in SKILL.md part B, step 6, as the task itself.
- Sub-agents reach files by absolute path only.
- Stop only processes you started, by their PID. Never use pkill -f or killall.
- Do not ask me questions. Go straight through the skill's phases.
```

Within that project, Claude is told to hand every helper step to a sub-agent, to stop only its own processes by PID (process ID), and to proceed without questions. Sub-agents reach files by absolute path only. The opening phrase "HOW THIS STEP IS RUN HERE" marks an agent as a helper.